**Q: I've used plenty of chat APIs and expected a "send message" method on the session. What is the equivalent for Claude Managed Agents in the Anthropic Go SDK?**

Input goes to a session as events, through `client.Beta.Sessions.Events.Send`. The arguments are the context, the session ID and an `anthropic.BetaSessionEventSendParams`. Its `Events` field is a slice of `anthropic.BetaManagedAgentsEventParamsUnion`, a union type in which you set the variant for the kind of event:

```go
events := []anthropic.BetaManagedAgentsEventParamsUnion{{
    OfUserMessage: &anthropic.BetaManagedAgentsUserMessageEventParams{
        Content: []anthropic.BetaManagedAgentsUserMessageEventParamsContentUnion{{
            OfText: &anthropic.BetaManagedAgentsTextBlockParam{Text: "Summarize the repo README"},
        }},
    },
}}
_, err := client.Beta.Sessions.Events.Send(ctx, session.ID, anthropic.BetaSessionEventSendParams{Events: events})
if err != nil {
    panic(err)
}
```

A user message uses `OfUserMessage`. The same method also sends `OfUserToolConfirmation`, which allows or denies a paused tool call. Open the session's event stream before sending a message, since it only delivers events that occur after it opens.